# What the model receives: tables and animated images on the Claude API

An attachment can reach a Claude model in a form that differs from what the developer pictures. Two cases show why the form of an input deserves attention.

**Tables.** A CSV can be supplied in two ways. The in-context approach pastes the rows into the prompt, so the model answers from the text itself. The file approach uploads the CSV through the Files API and uses the `code_execution_20260120` tool. On August 19, 2026, Anthropic compared the two on Claude Sonnet 5 and Claude Opus 5, using a 1,862-row slice of a public liquor-sales CSV and 25 aggregate questions. Ground truth came from pandas, and grading required an exact match.

With the rows in context, Claude Sonnet 5 got 6, 7, and 7 questions right in its three runs. The mean is 6.67 of 25, or 26.7%. The conditions matter when quoting that figure. Thinking was disabled, because the in-context approach cannot complete at the default setting. Output was capped at 4,000 tokens, and prompt caching was not used. A developer who needs aggregates over a table of that size has reason to test the Files API with code execution on the same questions.

**Animated images.** The Claude API uses only the first frame of an animated GIF, so anything that appears in later frames is not used. In Anthropic's prompt cache runs on Claude Sonnet 5.5, the job's one animated GIF was replaced by a PNG of its first frame, and the two counted as the same number of input tokens.